A code review bot gets a normal-looking answer, sends its next message against that answer's `id`, and receives a 404 error with `thread_not_found`. Its logs show that a backup model produced the answer.

This is how message threads (beta, header `message-threads-2026-08-12`) combine with server-side fallback on the Claude API. A thread holds a conversation on the server so the bot can send only new messages, and each thread keeps a single model. When a request with `fallbacks` is answered by a fallback model, the API doesn't store that turn.

The bot still receives the response as usual and can post the review. It can't pass that response's `id` as `previous_message_id`. The sign of this case is a `fallback_message` entry in `usage.iterations`. To carry on, the bot sends the full conversation, including that response and its next message, in a new create request.